`llm_eval.py` is a script in the claude-cookbooks summarization evaluation that contains custom evaluation metrics built on language models. Those metrics use language models to assess various aspects of generated text, such as coherence, relevance or factual accuracy. It is one of the three custom evaluations in Anthropic's Promptfoo suite for the guide, together with `bleu_eval.py` and `rouge_eval.py`.